When a workload using the Claude Platform `ant` CLI picks the wrong credential or workspace, the diagnosis starts with seeing what the CLI chose. The credential could have come from the API key environment variable, an OAuth sign-in, federation, Google Cloud, or a profile. One command reports that choice together with the active profile, the active token's workspace, and the paths of the configuration directory, and it labels the winning entries `(active)`. That command is:

```bash
ant auth status
```